"Real deliverables" is the name that Anthropic's Claude Cowork product guide gives to the finished files Cowork produces. These include Excel files with working formulas, PowerPoint decks and formatted documents, which the guide says a user can hand off without reformatting. For further changes, spreadsheets and slides can be opened and refined in Claude for Excel and Claude for PowerPoint.